An attorney completed her legal assistant's setup some time ago, and her answers sit in an older storage folder. She worries that she will have to give them all again. The cold-start-interview skill in Anthropic's privacy-legal plugin (anthropics/claude-for-legal) includes a migration step for this case. It looks for a practice profile, CLAUDE.md, at the old cache path:

```
~/.claude/plugins/cache/claude-for-legal/privacy-legal/*/CLAUDE.md
```

Two conditions apply. The old file must be populated, meaning it has no `[PLACEHOLDER]` markers, and no CLAUDE.md may exist yet at the config path, `~/.claude/plugins/config/claude-for-legal/privacy-legal/CLAUDE.md`. When both hold, the skill tells Claude to copy the file to the config path and show the user what was migrated, so she can check that her earlier answers came across.